# Memo: Claude Platform features for the grant-writing assistant

To the team building the assistant that reads funder guidelines and drafts applications: four features match our requirements.

**Requirement: understand the guidelines as published.** Funders distribute PDFs with budget tables and timeline charts. With PDF support, we send those files to Claude, and it can read their text, pictures, charts and tables.

**Requirement: writers must be able to verify what the assistant says.** When a writer asks whether travel costs are eligible, the reply should point to its basis. Citations does this by making Claude's answers about our documents cite the exact passages supporting each claim.

**Requirement: work with office files and follow our template.** Agent Skills bundle instructions, metadata and optional scripts into reusable packages that Claude applies automatically when they are relevant. Anthropic's pre-built Agent Skills cover Word, Excel, PowerPoint and PDF files, which matches the narrative, the budget sheet and the pitch slides. Our section order and tone rules belong in a Custom Skill, which we write and upload to our workspace.

**Requirement: long drafting sessions at a manageable cost.** Writers go back and forth for many turns over the same guidelines. Prompt caching reuses a cached prompt prefix from a recent request, and automatic caching is the form that needs only one top-level `cache_control` field. The cache breakpoint, which marks how far the cached prefix extends, is placed on the last cacheable block and moves forward as the conversation lengthens.